`"updates"`, in beta, limits the `thinking_delta` text of a Claude Messages API stream to the progress updates that some models write between tool calls. It is a value of the thinking display setting, which decides what text thinking deltas carry. Another beta value, `"titles"`, streams short titles that say what Claude is working on, with at most one title in each delta.